# Glossary of spans in a Messages tool runner trace

The tool runner is the Anthropic SDK helper that runs your tools and returns their results to Claude. With OpenTelemetry tracing set up for both the SDK and the Claude API, one run produces the spans below, listed from the outermost inward.

**Your root span.** Application code starts it, for example as `answer_question`, and calls the tool runner inside it.

**`anthropic.messages.tool_runner`.** The SDK emits this child of your span. Its own children run one after another: request spans and the spans for your tools.

**`anthropic.messages.create` (client).** The SDK records one for each request that the tool runner sends.

**`anthropic.messages.create` (server).** The Claude API's record of the same request sits beneath the client span.

**`anthropic.model_request`.** The API adds one under the server span for each model request. A single server span may hold more than one.

**`anthropic.tool_use web_search`.** This is an example of a tool span from the API, which adds one whenever it runs a server tool or an MCP connector tool. A web search can appear between two model requests without ending the Messages request.

**`anthropic.custom_tool_use get_weather`.** The SDK emits this span while the tool runner executes your tool. A request ends once the model asks for a custom tool, and the result travels in a new request with its own client and server spans.

Two cautions apply. The client spans, the tool runner span, and the custom tool spans exist only if SDK tracing is set up. Token usage for one request is also repeated on several of its spans, so a sum over every span in the trace overstates spend.